The Tool Access Guide in the subagent templates reference of the claude-automation-recommender skill, in Anthropic's claude-code-setup plugin, defines three cumulative access levels for subagents, which are specialized Claude instances with their own tool access:

- **Read-only:** Read, Grep and Glob, for reviews and analysis
- **Writing:** adds Write, for code generation and docs
- **Full:** adds Bash, for migrations and testing

Each level keeps the tools of the one before it.